**As an engineer, I'm curious: is it true that ABC Legal's developers hold off merging until an AI agent has reviewed the change?**

That's correct. Anthropic's August 2026 customer story reports that ABC Legal engineers wait for the AI Code Reviewer's review before they merge. This agent, part of the company's fleet of Claude Managed Agents, reviews every pull request across four codebases. It runs multi-model analysis and looks for three kinds of problems: security bugs, performance regressions, and credentials that have been committed to the code.